The box-office assistant of a regional theatre needs a tunnel to its seat-map MCP server. A code reviewer asks the developer what the single provisioning line in the deploy notes actually does, step by step, before approving it.

The line runs `setup init`, part of the setup component for MCP tunnels on Claude Platform (research preview):

```bash
docker compose run --rm setup init --api-url "$API_URL" --output dir:/path
```

It performs these steps:

1. It attaches to an existing tunnel, or creates one when no ID is supplied or stored.
2. It generates a CA and a server certificate.
3. It registers the CA.
4. It retrieves the tunnel token.
5. It writes all outputs to the destination set by `--output`.

The generated CA is ECDSA P-256 with 5-year validity, and the server certificate is RSA 4096-bit with a wildcard SAN and, by default, 90-day validity.